**Q&A: giving one team different settings on a Claude apps gateway**

*How do I target only some people?* Use the `match` block of a policy under `managed` in `gateway.yaml`. `match: { groups: [a, b] }` selects users whose JWT `groups` claim has either group, in the identity provider's exact casing. `match: { email_domain: example.com }` compares the text after the last `@` of the `email` claim, ignores case and accepts a single domain. Combining both keys requires both to match, while `match: {}` selects every authenticated user.

*How do I hold people on particular model versions?* Set `ANTHROPIC_DEFAULT_OPUS_MODEL` and `ANTHROPIC_DEFAULT_SONNET_MODEL` in their managed settings. The same variables accept custom IDs.

```yaml
managed:
  policies:
    - match: { groups: [platform], email_domain: example.com }
      cli:
        env:
          ANTHROPIC_DEFAULT_OPUS_MODEL: claude-opus-4-8
    - match: {}
      cli:
        env:
          ANTHROPIC_DEFAULT_OPUS_MODEL: claude-opus-4-7
          ANTHROPIC_DEFAULT_SONNET_MODEL: claude-sonnet-4-6
```

*Must the team policy repeat the Sonnet line?* No. The `match: {}` catch-all is a base layer, and `env` shallow-merges with it, as do `modelOverrides` and `skillOverrides`. The `platform` team gets Opus 4.8 from its own policy and inherits Sonnet 4.6. Everyone else stays on Opus 4.7 and Sonnet 4.6.

*Can I extend `availableModels` the same way?* No. That list and `permissions.allow` are allow-lists, and a specific policy's version fully replaces the base's. Write out every entry the team needs.

*What about changing one sandbox setting?* A `sandbox` block in any policy other than `match: {}` replaces the catch-all's block instead of merging. Copy the catch-all's remaining `sandbox` settings into the team's block.